**Splitting the work between client, middleware, and gateway in PHP**

Three parts cooperate when a gateway needs its own token and the Claude API behind it needs a key, under v1 of the Anthropic PHP SDK. The gateway strips its `Authorization` header before it forwards each request, because the API expects a single credential per request. A middleware sets `X-Api-Key` to the key and makes no `withoutHeader` call. The client constructor can't take both values, so it receives only the token, as `authToken`:

```php
$client = new Client(authToken: $token);
```